The author of an open-source starter template is finishing its README. The template shows how Claude can call tools on Model Context Protocol (MCP) servers kept inside a private network, with a toy weather-station server as the demo. She wants a "Limits" paragraph that repeats the platform's published statuses instead of guessing at them.

Her template relies on MCP tunnels on Claude Platform, a research preview in which two components inside the network, cloudflared and Anthropic's proxy, carry encrypted traffic to the private servers. For HIPAA, the feature's status is "Not eligible." A workload that needs HIPAA eligibility is therefore not covered when it uses an MCP tunnel. The zero data retention status is also "Not eligible," and the applicable endpoint is `/v1/tunnels`.

Her paragraph states these statuses and adds that Anthropic offers the preview with no uptime, support or continuity commitment.